**I run a little café and I'd love a card that gets customers onto our Wi-Fi, plus maybe a sign with a QR code. I assumed Claude's Barcode Generator plugin only does sheets of labels. Am I out of luck?**

You're not: label sheets are only part of what it makes. According to its listing on the Claude marketplace, the Barcode Generator plugin can also make a Wi-Fi card and a sign with a QR code, which covers both of your requests. The listing names two further outputs. One is a label for a shipping case. The other is a single UPC, EAN or ISBN code delivered as an SVG file, for times when you need one code and not a whole sheet.